**Worked example: three updates to one Managed Agents agent**

A team has a Claude Managed Agents agent at version 1 with a system prompt, a description, some skills, and the model object `{"id": "claude-opus-5-6", "effort": "high", "inference_geo": "global"}`. Here `effort` is the effort level and `inference_geo` is the pin on where model requests are served. The role of the agent isn't changing and it keeps its `name`, so the team updates it through `POST /v1/agents/{id}` and does not create a second agent, which would be the move for a new persona or purpose.

**Update 1: clear the description.**

```json
{"description": null}
```

The description is removed and all unsent fields stay put. Among the scalar fields, which are replaced when supplied, `system` and `description` accept `null` for clearing. `model` and `name` can't be cleared.

**Update 2: remove all skills.**

```json
{"skills": []}
```

The list is now empty, and `null` would have done the same. `skills`, like `tools` and `mcp_servers`, takes exactly the array that is sent, with no merging.

**Update 3: switch models.**

```json
{"model": {"id": "claude-opus-5-5"}}
```

Two settings change beyond the ID. Since the `id` differs and no `effort` was given, effort resets to the default for `claude-opus-5-5`; with an unchanged `id`, the stored `high` would have been kept. The geo pin is cleared too, because every `model` field other than `effort` is replaced along with the object.

Each request changed the agent, so it now stands at version 4.